When several Claude Tag domain entries are edited on the same day, the rule event just before a given one in the Activity Feed may belong to a different entry. Picking the right baseline for a `ccr_agent_proxy_rule_updated` event means looking back for the previous event whose `rule_id` matches. Comparing those two shows what changed, apart from rewritten path pattern or path prefix text. This holds for changes made in claude.ai and through the Claude Tag API (beta, for Claude Enterprise organizations only).